**`elicit_form_inputs: true`**

`elicit_form_inputs: true` is the option that Claude passes to the `display_pdf` tool in the user-driven approach of `/pdf-viewer:fill-form`, a command in Anthropic's PDF Viewer plugin.

```
elicit_form_inputs: true
```

With this option set, the server detects the form fields and prompts the user to enter values before the viewer opens. The filled PDF is displayed afterwards. The command intends this approach for simple, well-labeled forms.